**"Get participant identifier code" in Zoom CRC**

"Get participant identifier code" is the single endpoint in the Participant group of Zoom's Conference Room Connector (CRC), as listed in the Zoom plugin's granular OAuth scopes reference. Two granular scopes are given for it. Both use the `read` action on the resource `participant_identifier_code`, and they differ only in level:

```
crc:read:participant_identifier_code:admin
crc:read:participant_identifier_code:master
```